The secret store behind a music-licensing assistant went down for a moment, just after a record label's Claude credentials were renewed. The Python job raised an error, and the developer wants to know whether the new credentials are gone.

The job uses Anthropic's refresh sample for Linked billing on Claude Platform OAuth (beta). Its `refresh_connection()` fails with `RefreshOnHoldError` (`RefreshOnHoldException` in C#, Java and PHP) when a refresh token must not be sent again, and on every later call for that customer. The stored record keeps `on_hold` and `hold_reason`, which shows why the hold was set. When only the write failed, the error's `new_tokens` carries the tokens to store:

```python
try:
    refresh_connection(connection_id)
except RefreshOnHoldError as error:
    if error.new_tokens is not None:
        save_tokens(connection_id, error.new_tokens)
    else:
        raise
```

`save_tokens()` is the developer's own function for writing to the secret store. The error shouldn't be caught in order to refresh again.